"See how scientists are using AI" is a 3-minute lesson in Claude Academy's AI Fluency for Scientists (beta) course. It teaches that scientists use AI for ideas, data gathering, analysis and writing, and that in each of these AI does some of the work while the scientist still does some. The work passes back and forth between them, and the scientist decides which steps go to whom.